# Worked example: from coverage initiation to valuation with two Skills

An equity analyst is starting coverage of Company XYZ and has access to Claude for Financial Services Skills. These Skills are in research preview, limited to Claude for Financial Services users who sign up on the waitlist. Her job needs both research and a valuation, and like many financial workflows it benefits from several Skills used together.

**First, research.** The initiating coverage research Skill reviews a company's business model, competitive positioning and financial performance. She is specific in her request, giving the company name, the analysis type and a parameter:

```
Initiate coverage on Company XYZ. Include financial projections for the next
three years. Please use the initiating coverage research skill.
```

The Skill's key outputs are an initiation report with an investment recommendation and price target, a detailed financial model, and an executive summary presentation.

**Second, valuation.** She moves to the Discounted Cash Flow (DCF) modeling Skill, which builds models with WACC calculations, scenario toggles and sensitivity tables. Again the prompt identifies the company, the kind of analysis and what she needs from it:

```
Create a DCF model for Company XYZ with a five-year projection period and a
sensitivity table on the key assumptions. Please use DCF skill.
```

This Skill's outputs are an Excel DCF model, a sensitivity analysis, and an executive summary with a valuation range and key drivers.

**Third, verification.** Nothing leaves her desk yet. She picks the numbers that matter in the report and the model and traces each back to its source. She follows the same habit for deliverables that have nothing to do with the six financial Skills. Where a figure doesn't tie out, she points it out and asks Claude to revise.